**Timeline walkthrough: from enablement to a visible access event**

Four clocks govern Access Transparency, the Claude Platform feature that writes an `anthropic_access` event to the Compliance API Activity Feed when an Anthropic employee views covered content. This walkthrough follows one workspace through a sample week.

**Monday, 09:00: enablement.** The feature applies from the moment it is enabled for the organization or workspace, but content may take up to 2 hours to become covered. A Messages API request sent at 09:30 could fall inside that gap. Last week's requests, still in the retention window, might generate events if someone views them, though Anthropic gives no guarantee for content written before enablement. Reliable coverage starts on the enablement date.

**Tuesday, 14:00:06: a view.** A reviewer opens a covered message. This moment becomes the event's `accessed_at`.

**Tuesday, 14:00:09: recording.** Anthropic records the event, and this moment becomes `created_at`. The event usually shows up in the feed shortly afterward.

**By Thursday: delivery.** The delivery window is 2 business days from the access, and the same window applies to `cmek_preserve` events, which record content preservation. `accessed_at` can therefore be up to 2 business days older than the moment the event appears, which makes the feed unsuitable for real-time alerting.

**What this means for a poller.** Activity Feed entries usually have a 1-minute indexing lag, but these two event types are exceptions and can surface up to 2 business days after `created_at`. A job that fetched Tuesday's `created_at` window on Tuesday night and never looked back could miss the 14:00:09 event permanently. Each new window should overlap the previous one by at least 2 business days.